# Two logs for one sign-in: brokered Entra authentication in Claude Desktop on 3P

A brokered sign-in involves two programs. Claude Desktop on 3P starts the Microsoft Entra ID sign-in, and the OS identity broker, the Microsoft sign-in component of the operating system, shows the account picker and issues the token. Nothing opens in a web browser, and the app never handles the user's password. Each of the two programs leaves its own record, and an administrator investigating a failure can consult both.

**The app's log.** Claude Desktop notes two things about a brokered sign-in in its own log: when the attempt was made, and which error came back. The time is useful for finding the matching entries in the broker's log.

**The broker's log.** The broker's diagnostic log is not stored inside Claude Desktop. The broker writes it outside the app, in a place that differs by operating system.

On Windows, the broker is Web Account Manager (WAM), and its events are listed in Event Viewer. The path is **Applications and Services Logs → Microsoft → Windows → AAD → Operational**.

On macOS, the broker is provided by the Intune Company Portal app and the Microsoft Enterprise SSO plug-in. Company Portal sends its diagnostics to the unified log, and this Terminal command displays the most recent hour of them:

```
log show --predicate 'subsystem == "com.microsoft.CompanyPortalMac"' --last 1h
```

Suppose a user reports that sign-in failed twenty minutes ago. The app's log supplies the time and the returned error. The administrator then opens the AAD **Operational** log if the computer runs Windows, or runs the `log show` command if it is a Mac, and reads the entries from that time.